The prompt for an analyzer subagent, which proposes the next change when hill-climbing a Claude-powered app on an eval, has two parts. The evidence is the current artifact being iterated on, the train-split rows of `results.jsonl` with each case's full `grade` dict, and the matching transcripts. The constraints are the round's target metric with its direction (higher or lower is better), the guardrail metrics that must not regress, the off-limits list, and the noise floor on the metric, which is its chance variation.